A two-person startup wants to launch an AI feature for its recipe app this month. The founder would rather not wait on sales calls and wants to pay only for what the app uses.

Claude Platform, Anthropic's developer offering built around the Claude API, has a "Build on your own" route for launching generative AI-enabled products. It includes access to all Claude models, usage-based tiers and pay-as-you-go pricing. Rate limits increase automatically. Deployment is self-serve through the Claude Console, so she can set things up herself, and Anthropic supplies prompting guides and developer docs to work from. If she later needs custom rate limits or hands-on help, Anthropic handles those through its sales team instead.